A game studio developer is puzzled: the place where his agent saves what it learns on the Claude API platform has stopped accepting new entries, and he can't hook it up to a fresh session either. Retrying changes nothing.

Both symptoms match an archived agent memory store. Once archived, a store rejects new memory writes and cannot be attached to new sessions. Archiving doesn't block every operation, though: deletion and redaction remain permitted for privacy scrubbing. Redaction scrubs the stored content of one historical version of a memory document while keeping that version's existence in the history.

To confirm the cause, he queries the Claude Compliance API activity feed, which records the archiving as `platform_memory_store_archived`:

```http
GET /v1/compliance/activities?activity_types[]=platform_memory_store_archived
```